**Q: We had All domains selected plus several extra domains listed. Since the HIPAA configuration was applied, Cowork commands can't reach any of them. Why?**

The leftover **All domains** selection is the cause. If it's still chosen under **Domain allowlist** when a Claude Enterprise organization applies the HIPAA configuration, the virtual machine that runs shell commands for Cowork (local mode) in Claude Desktop reaches only `anthropic.com` and `claude.com` hosts, plus your OpenTelemetry collector if Cowork monitoring is set up. Entries under **Additional allowed domains** have no effect in that state.

Ask an Owner to select a different **Domain allowlist** option in **Organization settings > Capabilities**. Doing so afterward undoes the problem, and doing so beforehand avoids it. Also check that **Allow network egress** is on, since the unified configuration can turn it off.